A "compare revisions" button is planned for a furniture maker's internal tool: click it, fetch the contents of two uploaded revisions of the assembly-guide package, and show what changed. The company uses Claude on Microsoft Foundry.

The package is a custom Agent Skill, a folder of instructions, scripts, and resources, and the call that downloads one version of a Skill is:

```
GET /v1/skills/{skill_id}/versions/{version}/content
```

Microsoft Foundry does not support this skill version download endpoint, so the button cannot be built on it there. The team would need to compare its own saved copies of each revision instead. A second condition applies on Foundry: Agent Skills are available on Hosted on Anthropic deployments only. On such a deployment the feature has stable status, and it is used through the Messages API with the `container` parameter and the code execution tool.